**Finding a failed mount, copy or working directory on Amazon Bedrock**

Suppose a mount or copy fails, or the `working_directory` cannot be created, in a beta Managed Agents session on Amazon Bedrock that has an `s3_mount` or `s3_object` resource. The Send Events request does not wait for the sandbox in that kind of session, so its success says nothing about whether the sandbox started. These failures are reported through `session.error` events, which can also carry causes beyond the ones named here.